Porting a furniture maker's cut-list agent to the workshop's own hardware, a developer reviews what each session used to receive: an uploaded file, a GitHub repository and a persistent set of timber notes. Only the last carries over as a session resource. Self-hosted environments in Claude Managed Agents accept `memory_store` as their only resource type. A memory store (public beta) holds small text documents that persist across sessions, and it attaches through `resources[]` at session creation, the same way as on cloud environments. In Python:

```python
session = client.beta.sessions.create(
    agent=agent.id,
    environment_id=environment.id,
    resources=[{"type": "memory_store", "memory_store_id": store.id}],
)
```

The `file` and `github_repository` entries have to come out of that array. One exception applies: memory stores are not available on self-hosted environments on Claude Platform on AWS or Claude Models on Google Cloud (Anthropic managed).